Claude Enterprise organizations are the only ones that can use Inference hooks, the feature that gets an allow or deny verdict from an organization's AI security server before inference. Claude Platform organizations, meaning API access through the Platform, are out of scope. The feature isn't available on Amazon Bedrock or Google Cloud either. Configuration requires the `organization:manage` permission in claude.ai, held only by the Owner and Primary owner roles.